**Adding a follow-up question next to a programmatic tool result**

*I've always appended a text block after my tool results on the Claude API. Can I keep doing that when the call came from Claude's code?*

Not in that case. With programmatic tool calling (Claude's code calling your tools from the code execution container, `code_execution_20260120` or later), a user message answering pending calls may hold nothing except `tool_result` blocks. This is valid:

```json
{
  "role": "user",
  "content": [
    {
      "type": "tool_result",
      "tool_use_id": "toolu_01",
      "content": "[{\"customer_id\": \"C1\", \"revenue\": 45000}]"
    }
  ]
}
```

Adding `{ "type": "text", "text": "What should I do next?" }` to that array makes the message invalid, even when it comes after the results. Your habit remains fine for regular client-side tool calls, which permit text following the results.